**Type hints for a Claude tool loop in Python**

*We annotate everything. Which SDK type names go on the tool, the history, the response and the results?*

Anthropic's Python inventory agent for the Claude API uses four types, with a client created by `anthropic.Anthropic()`:

```python
client = anthropic.Anthropic()

get_record: ToolParam = {
    "name": "get_record",
    "description": "Get a product or supplier record by ID.",
    "input_schema": {
        "type": "object",
        "properties": {"id": {"type": "string"}},
        "required": ["id"],
    },
}
messages: list[MessageParam] = []
results: list[ToolResultBlockParam] = []

def send() -> Message: ...
```

`ToolParam` annotates the tool definition. `list[MessageParam]` covers the conversation history that you pass as `messages`. `Message` is the type of the response, so it serves as the return type of a helper that wraps `client.messages.create`. The batch of `tool_result` blocks that you send back is a `list[ToolResultBlockParam]`.